# Decision guide: `asyncio.gather()` or `asyncio.as_completed()` with a lock

An async Python client that fetches many endpoints can return its results or accumulate them on the instance. Both options appeared in Session 2 of the Claude Cookbook "Memory & context management with Claude Sonnet 4.6" (published May 22, 2025). There Claude, acting as a code reviewer with the memory tool (`memory_20250818`, files under `/memories` that persist between conversations), fixed an `aiohttp` API client.

**Default: return results with `asyncio.gather()`.** Claude's main fix eliminated shared mutable state, meaning instance variables modified during concurrent work, and had `fetch_all()` return everything directly. It swapped `asyncio.as_completed()` for `results = await asyncio.gather(*tasks)` because `gather()` gives results back in order, handles the concurrency, and is simpler and cleaner for this use case. The review called the stateless design strongly preferred for async code.

**Exception: the instance absolutely must accumulate results.** Streaming or progressive updates are the examples given. Only then did Claude offer an `asyncio.Lock`, created in `__init__` and held around every update to the shared fields:

```python
class AsyncAPIClient:
    def __init__(self, base_url: str):
        self.base_url = base_url
        self.responses = []
        self.error_count = 0
        self._lock = asyncio.Lock()  # Add lock

    async def fetch_all(self, endpoints: List[str]) -> List[Dict[str, Any]]:
        async with aiohttp.ClientSession() as session:
            tasks = [self.fetch_endpoint(session, endpoint) for endpoint in endpoints]

            for coro in asyncio.as_completed(tasks):
                result = await coro

                # Protect shared state with lock
                async with self._lock:
                    if "error" in result:
                        self.error_count += 1
                    else:
                        self.responses.append(result)

        return self.responses
```

In this excerpt, `fetch_endpoint()` is the client's method for fetching a single endpoint. The loop keeps `asyncio.as_completed(tasks)`, and both `self.error_count` and `self.responses` change only inside `async with self._lock:`. Failed requests are counted but not appended to `self.responses`.